**Running both sides of a Claude Code policy check**

A policy that blocks process-starting mods has two outcomes to verify: the mod that calls `$.process.run` is refused, and the mod that calls nothing blocked is admitted. For `acme-guard`, Claude Code's example policy mod (a mod an organization lists in `prependPlugins`), one TypeScript file covers the pair, with inline mods `runner` and `reader` as the two cases. That file is `acme-guard/tests/guard.test.ts`. Running `claude plugin test` while in the `acme-guard` directory executes it, and with the example policy mod unchanged the two tests pass.